Before a pitch to a meal-kit startup, a freelance strategist needs to show how three established competitors talk about price and convenience. He wants the actual wording of their ads, the visuals, and when each one ran, across more than one platform.

Markifact's listing for its Claude plugin, Ad Library by Markifact, describes that job. According to Markifact, its Ad Library MCP, the part that does the searching, finds competitors' ads on five platforms: Facebook, Instagram, Google, TikTok and LinkedIn. It then pulls each ad's copy, creatives and dates, and compares the competitors' messaging and offers. For the strategist, those three steps line up with his request: locate the ads, collect their text, visuals and timing, and set the offers side by side. These capabilities are Markifact's own description of the tool.